Kwame runs the software for a community college's tutoring center. Some staff should control everything, some should run meetings, tutors should handle their own sessions, and interns should only look. He wants a starting point for sorting people into groups.

The Zoom plugin's authorization-patterns reference, part of the partner-built `zoom-plugin` in anthropics/knowledge-work-plugins, offers a role-based access control example. It defines a `ROLES` object with four roles, and each role has a `scopes` list of allowed OAuth permissions and a `description`:

- `admin`: "Full administrative access"
- `manager`: "Manage meetings and view users"
- `user`: "Manage own meetings and recordings"
- `viewer`: "View-only access"

One entry looks like this:

```javascript
viewer: {
  scopes: [
    'meeting:read',
    'recording:read'
  ],
  description: 'View-only access'
}
```

These roles are examples for the developer's own backend and are not Zoom's internal authorization mechanisms, so Kwame defines them in his application.